# Worked example: two follow-up questions from one conversation

An analyst's Python tool has spent many turns discussing a sales dataset with Claude. It uses the SDK helper for message threads, a Claude Messages API beta (header `message-threads-2026-08-12`) in which the server keeps the conversation for a short time. The analyst now wants two separate structured answers that share the same history. The output format was supplied when the helper was created, since later turns cannot alter it.

```python
thread.append(...)           # stage a shared note
branch = thread.fork()       # copy the thread

first = thread.parse(...)    # question A
second = branch.parse(...)   # question B

print(thread.previous_message_id)
print(branch.messages)
```

**Staging.** `append` adds messages to the helper with no API call. The equivalents are `thread.Append(...)` in C# and Go and `$thread->append(...)` in PHP.

**Forking.** `fork()` makes no request either. It copies the conversation, the fields and the request options. C# and Go write `thread.Fork()`, PHP writes `$thread->fork()` and Ruby writes `thread.fork`.

**Asking.** `thread.parse(...)` is how Python and TypeScript obtain the parsed result. The call on `branch` is that fork's first turn, so it uploads the whole conversation in a new create request. From then on the two threads are independent.

**Inspecting.** `previous_message_id` holds the response `id` from which the next turn continues. TypeScript names it `thread.previousMessageId`, C# `thread.PreviousMessageID`, Go `thread.PreviousMessageID()`, Java `thread.previousMessageId()` and PHP `$thread->previousMessageId()`. The `messages` member returns the full conversation, reached as `thread.Messages` in C#, `thread.Messages()` in Go, `thread.messages()` in Java and `$thread->messages()` in PHP.